**Questions and answers about the Zoho PageSense MCP Server**

*What is it?*

The Zoho PageSense MCP Server is an MCP connector listed on the Claude marketplace. An MCP connector is a server that gives an AI assistant a set of tools to call. According to its listing, this one lets AI assistants analyze and optimize website experiences and the behavior of website visitors, and the work is done using natural language.

*How many tools does it provide, and what are they called?*

There are four:

- `ZohoMCP_executeTool`
- `ZohoMCP_getFeatures`
- `ZohoMCP_getSchema`
- `ZohoMCP_listTools`

All four names begin with the prefix `ZohoMCP_`, and none of them contains the word PageSense. The marketplace listing gives these names without describing what each tool does.

*Which kinds of website data can it draw insights from?*

Five are named in the listing. The connector can access insights from visitor analytics, polls, funnels, heatmaps and experiments.

*Is there a tool named for each of those five areas?*

No. The tool list has four entries, and none is named after heatmaps, funnels, polls, experiments or visitor analytics. The five areas come from the prose description of the Zoho PageSense connector, while the four `ZohoMCP_` names appear separately under the heading "Tools."

*Where does someone start on the listing page?*

The Zoho PageSense page on the Claude marketplace has an "Add to Claude" link, which opens in a new tab.